**Long chat loop on the Claude API, cache reads have collapsed. How do I pin down the exact spot where the prefix breaks?**

Capture the complete JSON body of several requests in a row, then compare each one with the one right after it. Prompt caching is a prefix match, so differences at the tail are fine: that is simply the turn you just appended. The part to inspect is the overlap. Everything the earlier request sent should show up again, byte for byte, at the start of the later request. Remove the `cache_control` markers before comparing, since they move each turn without hurting anything. Then read forward through the overlapping region and stop at the first mismatch. That position is where the cache was invalidated.